A teaching assistant named Wen inherited a lab machine with several Claude Code plugins already installed. She keeps a spreadsheet of what each one does, filled in by browsing directories and guessing which files matter.

Claude Code can produce that overview for her. For any loaded plugin (installed, found in a skills directory, or passed with `--plugin-dir` or `--plugin-url` in the same command), she runs:

```bash
claude plugin details formatter
```

The output opens with four identifying facts: the plugin's name, version, description, and source. After them comes a section headed `Component inventory`, which lists five kinds of component that the plugin brings along: its skills, agents, hooks, MCP servers, and LSP servers. Wen can run `claude plugin list` to get the names of the installed plugins, then repeat `claude plugin details` for each and copy the inventory into her spreadsheet.